A high school librarian is drafting a handout on working well with AI assistants. His draft is a loose pile of tips, and he wants a small set of named skills to organize it around.

The AI Fluency Framework gives him four competencies: Delegation, Description, Discernment and Diligence. These are the skills that Claude Academy's course on teaching AI Fluency helps educators pass on to students, and the handout can use one heading for each. The course's teaching approaches handle the four differently. A linear approach takes them in the order Delegation, Description, Discernment, Diligence. A non-linear approach starts anywhere and moves flexibly among them, and a focused approach goes deep into just one. The course is aimed at educators who have already worked with the framework, so the librarian should gain that experience before teaching it.